**Inside MSApps Python LSP: the two included parts compared**

The MSApps Python LSP plugin, made by MSApps and offered in the Claude marketplace, lists two items under "What's included". Their names are similar, so it helps to keep them apart.

| | `python-lsp` | `python` |
|---|---|---|
| What it is | A skill | A component included besides the skill |
| What the listing says about it | It describes when Claude is to use the skill and gives trigger phrases | "Runs on your computer" |

The first item, `python-lsp`, is a skill whose description tells Claude when to use it. That description opens this way: "Use this skill whenever Claude needs semantic intelligence on Python source — type errors, import resolution, go-to-definition, find-references, or hover type information." Semantic intelligence here means knowledge of what the code's names and types mean, as the five listed examples show. The description also carries trigger phrases, which are wordings that signal the skill is relevant, and one of them is "Python LSP".

The second item has the shorter name `python`. Its listing entry states where it executes: on the user's own computer.

Both parts belong to a plugin whose stated job is real-time Python code intelligence for Claude, delivered by way of the Pyright language server, a program that analyzes Python code. The plugin's headline names type errors, go-to-definition, find references and hover. The skill's description covers those same four and adds a fifth, import resolution.